**Full program paths in a copied plugin hook**

Full paths are how a plugin hook should name programs once it has been copied into Claude Code managed settings on the remote machine of a Claude Desktop SSH session. First install the programs that the scripts call, such as `python3` or `jq`. Then refer to each one by its full path, located outside users' folders, in three places: the scripts, the scripts' first lines, and the hook's command.